**Q: Employees keep signing up for their own Claude accounts with work email addresses. Can we stop that, and is there a list of all the orgs we actually have?**

If your company has enrolled in Claude's centralized management, in beta on Enterprise plans, both are on the Organizations page of the parent console at admin.claude.com.

In the Security section of that page is a control called Restrict organization creation. It blocks new organizations on your company's verified domains, and that includes personal accounts.

The same page gives you the overview: it shows every child organization, meaning each individual Claude organization under your company's parent organization, in one place with its type and ID. Parent organization owners and admins can use this page.